**`spend limit reached (daily; resets ...)`**

The form `spend limit reached (daily; resets 2026-08-09 00:00 UTC)` is the wording a Claude apps gateway server used from v2.1.225 until v2.1.319. In that range of gateway server versions, the message Claude Code showed after you reached the operator's spend cap named two things: the cap's period, `daily` in this example, and the time the cap reset.